"What does it start from, and what does it produce first?" a structural biologist asks before agreeing to be listed as named staff on a design project. His colleague shows him the declared use case template from the Binder Gauntlet guide, in Anthropic's anthropics/life-sciences repository.

The template describes the opening of each session in order. The program's model reads experimental structures of a target protein domain. It proposes a binding site and states its rationale. It then runs backbone-generation and sequence-design tools to produce candidate miniprotein binders, small designed proteins of roughly 50 to 120 residues.

The template also fixes the inputs. They are public Protein Data Bank entries and UniProt records and, later, the organisation's own unpublished structures of the same kinds of target. His unpublished structures therefore fit the declared inputs when they are of those target kinds.